**Our docs always fall behind the code. A colleague told me Mintlify just publishes fixes on its own whenever we ship something. Is that how it works?**

Not quite, because there is a review step. Mintlify, a documentation platform powered by Claude, offers automatic docs updates through what it calls an always-on agent. According to Mintlify's Claude Marketplace listing, the agent connects to your code and the context around it. When something changes, it drafts the doc updates and opens a pull request for your review. So the automatic part is the drafting, and the result reaches you as a proposed change to look over.